Reviewing a draft, a senior analyst notices that the table of rival companies ends with a single average and then stops. She wants to know what the house format expects there. In the report template of the initiating-coverage skill, part of the equity-research plugin in Anthropic's anthropics/financial-services repository, the trading comparables table closes with a statistical summary of five rows, in this order: Max, 75th Percentile, Median, 25th Percentile and Min. Each row carries a value for every numeric column, from market cap through EBITDA margin, so a reader sees the spread of the figures as well as their middle.

After the summary comes "Implied Valuation", a calculation that applies the peer multiples to the covered company's own metrics. The draft therefore needs two fixes: five summary rows in place of the lone average, and the implied valuation worked out below them.